`page_location` is the citation type that the Claude API returns when the cited document is a PDF. It includes `cited_text`, the passage quoted from the PDF; `document_title`, the title you gave on the document block; and `start_page_number` and `end_page_number`, which give the page range. No position within the page is included. Citations are available on all current Claude models, and this example comes from the Claude Cookbook's Citations notebook, which uses `claude-sonnet-5-5` with the Python SDK.

```json
{
  "type": "page_location",
  "cited_text": "In 2023, Amazon\u2019s total revenue grew 12% year-over-year (\u201cYoY\u201d) from $514B to $575B. ",
  "document_title": "Amazon 2023 Shareholder Letter",
  "start_page_number": 1,
  "end_page_number": 2
}
```